Third-party ratings carry three disclosure requirements in the Claude for Financial Advisors SEC compliance checklist, a snapshot of the rules as of July 2026: the date and period of the rating, the identity of the rating provider, and whether compensation was paid in connection with obtaining or using it. The adviser must also have a reasonable basis to believe the survey methodology was fair, meaning it was structured to make favorable and unfavorable responses equally easy to give.